**Q: A member signing in to Claude Desktop hit a Microsoft page saying "You cannot access this right now." I'm a tenant administrator for Claude for Government. Which portal setting unblocks them?**

None of them will. When Claude for Government sign-in stops at a Microsoft page with that title, a Conditional Access policy blocked the attempt. Nothing in Claude Desktop and nothing in the Claude for Government web portal changes that outcome, so adjusting settings in either place won't get the member through. Send the problem to your agency's identity team, since they are the ones who resolve it.